**Video tiles in our Zoom Video SDK iOS app drift out of step with who's really in the session. We draw them from a cached array of participants. Is that likely part of the problem?**

Yes, that matches the first fix in the Zoom plugin's iOS troubleshooting guide, part of the Video SDK skill in Anthropic's knowledge-work-plugins repository. For a participant list or video tiles that desync, it says: "Rebuild UI from delegate events, not cached arrays only." Delegate events are the notifications the SDK delivers to your app's delegate, and the interface should be rebuilt from those events instead of relying on the cache alone. The guide's second instruction for this symptom is to handle reconnects and the app's transitions between foreground and background.